Gustavo maintains the deployment pipelines at an agricultural sensor company. He is setting up identity-based access to Claude, and he wants to add a new issuing party to the organization and see which ones already exist.

The Claude API's beta reference calls this resource a federation issuer, part of workload identity federation (WIF). One path serves both of Gustavo's needs. He creates an issuer with `POST` and lists issuers with `GET`:

```
POST /v1/organizations/federation_issuers
GET  /v1/organizations/federation_issuers
```

Both calls require an OAuth access token with the `org:admin` scope, and an Admin API key is not accepted for either, including the list call. Gustavo gets the token from `ant auth login --scope org:admin` or from a workload identity federation rule, then lists the existing issuers before creating his own.